People drift in and out of an online book club all evening, renaming and muting themselves as they go. The member who built the club's video page needs the grid of tiles to keep up.

Three web Zoom Video SDK events cover this in the Session Join Pattern example of the Zoom plugin, a partner-built Claude plugin in Anthropic's knowledge-work-plugins repository. `user-added` and `user-removed` each deliver an array of users, so handlers iterate over the payload. `user-added` is where the example says to create UI containers for new participants. `user-removed` detaches the video of each person who left. `user-updated` fires on changes such as name or mute state, and is the place to update UI state.

```javascript
client.on('user-added', (payload) => {
  console.log('User(s) joined:', payload.map(u => u.displayName));
});
client.on('user-removed', (payload) => {
  payload.forEach(user => {
    stream.detachVideo(user.userId);
  });
});
client.on('user-updated', (payload) => {
  console.log('User(s) updated:', payload);
});
```